A user of Claude on mobile who enlarges an MCP App and later closes it lands at the scroll position in the conversation where they left off. To find the larger view in the first place, that user needs a visible cue, which the app should supply, for example tap-to-expand or a fullscreen button. The movement from the inline card to the larger view is the smooth inline-to-fullscreen transition.